**Q: I've got a function that has a model score an output. Where do I plug it into my test loop, and what should I keep from it?**

Call it right after you generate the output for a test case. Claude Academy's Claude with Amazon Bedrock course does this in Python, where `run_prompt` produces the output and `grade_by_model` is the model grader that returns a parsed JSON evaluation:

```python
def run_test_case(test_case):
    output = run_prompt(test_case)

    # Get model evaluation
    model_grade = grade_by_model(test_case, output)
    score = model_grade["score"]
    reasoning = model_grade["reasoning"]

    return {
        "output": output,
        "test_case": test_case,
        "score": score,
        "reasoning": reasoning
    }
```

The returned dict has four keys. It keeps the output and the test case, plus the `score` and `reasoning` values taken from the grader's result.